**`mint_jti`**

`mint_jti` is a bare UUID on the Compliance API activity `ccr_agent_proxy_anthropic_oidc_token_minted`, and it identifies the attempt to mint a short-lived identity token for the Claude Code agent proxy. One mint through the Claude Tag mint broker produces two minted events carrying the same `mint_jti`: the broker's own report and the agent proxy's record. Each non-empty value belongs to at most one issued token. The field is empty on events for mints that did not travel through the broker.